**Questions and answers: preparing inputs for a multi-channel marketing review with Claude**

*Do I have to merge my social, search and email data before giving it to Claude?*

No. Building a unified view of several channels manually costs hours, and Claude takes on the consolidation along with the analysis. Working from multiple data sources, it finds channel patterns, identifies where budget could be reallocated, and gives recommendations you can act on.

*My files use different formats and names, and some fields are empty. Is that a problem?*

Claude can work with mixed formats, inconsistent naming and incomplete fields, so the data can go in as-is. Time spent collecting comprehensive information from several channels is more useful than time spent perfecting the formatting.

*Can reports from previous years be brought into the same layout as a new dashboard?*

Yes. Attach the earlier performance reports and ask Claude to reformat them to match the new structure. Claude reorganizes the content while preserving your data and insights, which makes the old and new work consistent.

*Does it help to connect other tools to Claude?*

It helps when you use Research, the Claude feature that investigates connected tools and online sources in depth and can be used for competitive benchmarking. With multiple integrations connected, Research has more context, and Claude can cross-reference internal knowledge with external market data.